**If I record in one matter's file that the client wants English law, that becomes my standard position for other matters in the employment-legal plugin too, right?**

No. In the `matter.md` template of the matter-workspace skill, part of the employment-legal plugin in Anthropic's claude-for-legal repository, that entry belongs under "Matter-specific overrides". The template defines the heading as "Any deviation from the practice-level playbook that applies to this matter and only this matter." Its sample entries concern a liability cap, tone and governing law:

```markdown
- [e.g., "LoL cap: client requires 24 months, not house standard 12."]
- [e.g., "Tone: relationship-preserving — counterparty is a strategic partner."]
- [e.g., "Governing law: must be English law, not Delaware."]
```

An override like these is confined to the one matter whose file holds it.